`left_click` is a mouse tool in the `computer` toolset of the Claude Messages API. It clicks the left mouse button at a specified (x, y) pixel coordinate. When `coordinate` is omitted, the click happens at the current cursor position instead. The tool's input type is `ComputerLeftClickInput`, and a call to it is described by a `ComputerLeftClickToolUseBlock`, which includes these fields:

```
input: ComputerLeftClickInput
name: "left_click"
toolset_name: "computer"
```